Hannah's company uses Claude Platform on AWS, and a central infrastructure team keeps its AWS KMS keys in a separate AWS account. She wants one of those keys to encrypt a new project's stored data and plans to name it in the creation request.

The setting is the Workspace's `external_key_id`, which attaches a customer-managed encryption key (CMEK) and requires CMEK to be enabled for the organization. On Claude Platform on AWS, the value for an AWS KMS key is the key's ARN. The organization's own key must be a single-Region key in the same Region as the Workspace.

Her plan needs one change. A key outside the Workspace's AWS account can be attached only by updating an active Workspace. Hannah therefore creates the Workspace without `external_key_id` and attaches the ARN afterward with an update. The attachment is write-once, so the key cannot later be detached or replaced.